**Q: I have my list of CA fingerprints in use on our Claude Enterprise MCP tunnel. How do we pick what to revoke, and what if they're all in use but we need room?**

Hand the list to an Owner, who compares it with the certificate authorities (CAs) under **Certificates** that aren't revoked. A CA missing from your list gets revoked by the Owner, provided no replacement is under way and the required tool call tests pass. If every CA appears on the list, nothing is revoked.

To free space in that case, remove a cluster or host whose CA no other install shares. When none qualifies, or the tunnel has a single install, contact your Anthropic account team. Research preview tunnels in claude.ai need release 3.0.0 or later.